**In Anthropic's AI-native SDLC rollout, does each team's tech lead set the priorities and pick their own approach?**

No. In "The path to an AI-native SDLC: where and how to start" (December 17, 2026), priorities belong to the executive sponsor for engineering, security and assurance. That person is the DRI, or directly responsible individual, for priorities and agrees to one approach for all teams. The tech lead has a different job in the article's list of owners: writing the review policy. SDLC refers to the software development lifecycle, which the article divides into plan, design, build, test, deploy and maintain.